**Q: I inherited a Messages API request where the `web_fetch` tool has `"allowed_callers": ["direct"]`. What is that line doing? Can I delete it?**

That setting turns off dynamic filtering on Claude's web fetch tool. Dynamic filtering lets Claude write and run code that discards irrelevant parts of fetched content before it reaches the context window.

```json
{
  "type": "web_fetch_20260318",
  "name": "web_fetch",
  "allowed_callers": ["direct"]
}
```

Find out why it was added before removing it. Versions `web_fetch_20260209` and later use dynamic filtering, and for that reason they are not eligible for Legacy ZDR or EFS ZDR (zero data retention) by default. Deleting the line removes the switch that disables filtering. Keeping it means giving up the token savings that filtering provides. ZDR restrictions for Covered Models apply either way.